The devextreme-button skill is part of Dx Devextreme, a Claude marketplace plugin made by DevExpress. It helps developers use the DevExtreme Button component, whose identifier is dxButton, in Angular, React, Vue, jQuery and ASP.NET Core Controls. The skill is meant for use when someone asks about topics such as Button configuration, click handling or icons.